**Runbook: from access request to pushed images for self-hosted Claude Managed Agents**

Before Helm touches the cluster, a Kubernetes install of self-hosted Claude Managed Agents needs the release archive and three container images.

1. **Obtain the archive.** Ask your Anthropic account team for access to the download. If your Claude Console organization has access already, sign in to the Claude Console and switch to that organization.
2. **Extract it and stay at the top.** All install commands run from the archive's top directory.
3. **Check your machine.** It needs `helm`, `kubectl`, `docker buildx`, `openssl`, and the `ant` CLI.
4. **Choose a registry** that the cluster can pull from.
5. **Set the variables.** `PLATFORM` is the architecture of your nodes. `TAG` is the release's version, the part of the archive's name after the `v`.
6. **Build and push.** The server and dispatcher builds name a Dockerfile and use the top directory as context, while the sandbox build uses `kubernetes/sandbox` as its context.

```bash
REGISTRY=us-docker.pkg.dev/my-project/cma
TAG=1.2.3
PLATFORM=linux/amd64

docker buildx build --platform "$PLATFORM" -f kubernetes/server/Dockerfile -t "$REGISTRY/cma-server-image:$TAG" --push .
docker buildx build --platform "$PLATFORM" -f kubernetes/dispatcher/Dockerfile -t "$REGISTRY/cma-dispatcher:$TAG" --push .
docker buildx build --platform "$PLATFORM" -t "$REGISTRY/cma-sandbox:$TAG" --push kubernetes/sandbox
```

Both Helm charts, `cma-server` and `cma-sandboxes`, expect images tagged with the release's version, so a tag of your own invention does not fit.

7. **Write down `TAG` for later.** The same value goes on a top-level line in `cma-server-values.yaml`, such as `release: 1.2.3`. An install without that line works, but the chart then refuses any later `helm upgrade`, including one that changes only a setting.